Flipping a debug flag in `config.json` inside the Claude API's code execution sandbox shows up in the response as a call with `path`, `old_str`, and `new_str`:

```json
{
  "type": "server_tool_use",
  "id": "srvtoolu_01E6F7G8H9I0J1K2L3M4N5O6",
  "name": "text_editor_code_execution",
  "input": {
    "command": "str_replace",
    "path": "config.json",
    "old_str": "\"debug\": true",
    "new_str": "\"debug\": false"
  }
}
```

Opening a file uses the `view` command with just `path`, while writing one uses `create` with `path` plus `file_text`. All three are followed by a `text_editor_code_execution_tool_result` block, and all three are recorded under the sub-tool name `text_editor_code_execution`.